# Decision guide: Gradle or Maven for the Anthropic Java SDK

The Claude API Java quickstart works with either build tool, so the choice can follow whichever one is already on your `PATH`. Three things are common to both routes. You need a JDK (25 or later). The SDK is the Maven Central artifact `com.anthropic:anthropic-java`, shown here at version 3.27.0, and Maven Central lists the current version. The program is a file named `QuickStart.java` in the project's Java source directory, usually `src/main/java/`.

## If you use Gradle

Save this as `build.gradle.kts`:

```kotlin
plugins {
    application
}

repositories {
    mavenCentral()
}

java {
    toolchain {
        languageVersion = JavaLanguageVersion.of(25)
    }
}

dependencies {
    implementation("com.anthropic:anthropic-java:3.27.0")
}

application {
    mainClass = "QuickStart"
}
```

The Java version lives in the toolchain block, and the entry point is recorded in the file as `mainClass`. The run command is `gradle run`.

## If you use Maven

Save this as `pom.xml`:

```xml
<project xmlns="http://maven.apache.org/POM/4.0.0">
  <modelVersion>4.0.0</modelVersion>
  <groupId>com.example</groupId>
  <artifactId>quickstart</artifactId>
  <version>1.0-SNAPSHOT</version>
  <properties>
    <maven.compiler.release>25</maven.compiler.release>
    <project.build.sourceEncoding>UTF-8</project.build.sourceEncoding>
  </properties>
  <dependencies>
    <dependency>
      <groupId>com.anthropic</groupId>
      <artifactId>anthropic-java</artifactId>
      <version>3.27.0</version>
    </dependency>
  </dependencies>
</project>
```

Here the Java version is the `maven.compiler.release` property, and the SDK's coordinates are split across `groupId`, `artifactId` and `version`. This file does not name the main class, so the command line supplies it: `mvn compile exec:java -Dexec.mainClass=QuickStart`.

## Where each setting goes

| Setting | Gradle | Maven |
|---|---|---|
| Build file | `build.gradle.kts` | `pom.xml` |
| Java 25 | `JavaLanguageVersion.of(25)` | `maven.compiler.release` |
| SDK | `implementation(...)` line | `<dependency>` element |
| Main class | `mainClass = "QuickStart"` | `-Dexec.mainClass=QuickStart` |